**The `send_payment_reminder_acme` action template**

`send-payment-reminder-to-acme.ts` is an example TypeScript action template in the email-agent demo of `claude-agent-sdk-demos`, with the id `send_payment_reminder_acme`. An action template pairs a `config` with a `handler` function. This one emails a payment reminder for overdue invoices to accounts.payable@acmecorp.com, an address hard-coded in the handler. Its `parameterSchema` requires four parameters: `invoiceNumber`, `amount` and `dueDate` as strings, and `daysPastDue` as a number.

```typescript
required: ["invoiceNumber", "amount", "dueDate", "daysPastDue"]
```